A systems administrator pasted the wrong disk identifier into his settings, saw a research job fail, corrected the typo and waited for a retry that never came. In the Archil EDGAR demo from anthropics/claude-quickstarts, that is expected. The script `on-work.py` handles each claimed session. If it exits non-zero, for example on a bad disk ID or an expired token, the poller stops that work item and the session is not re-queued. He has to fix `.env` and create a new session.

He also wonders how many jobs run at once. `start.sh` launches `WORKERS` pollers, the host processes that claim sessions, and the default is 3. One poller serves one session at a time, because the `ant` CLI stops a work item when `on-work.py` returns.